**Q: I set a small `limit` when listing my org's rate limits on the Claude API and got part of the list. I tried `page=2`, thinking it was a page number. How do I get the rest?**

The `page` parameter of `GET /v1/organizations/rate_limits` takes a cursor, not a number. When `limit` truncates the result, the response includes `next_page`, an opaque string. Send that value back as the `page` query parameter to fetch the following entries. Here `NEXT_PAGE` holds the value from the previous response:

```bash
curl "https://api.anthropic.com/v1/organizations/rate_limits?limit=2&page=$NEXT_PAGE" \
    -H 'anthropic-version: 2026-10-21' \
    -H "Authorization: Bearer $ANTHROPIC_API_KEY"
```

Repeat until `next_page` is `null`, which means no entries remain beyond that response.